**Decision guide: choosing a design and a file from Bubble Letter Generator**

Bubble Letter Generator, a plugin for Claude, offers several designs and several file types. These questions sort out which ones fit a project.

**Does the project suit the plugin?** The marketplace description of its bubble-letter-generator component says to use it when someone wants a name, several names, a few words or the alphabet in bubble, balloon, puffy or graffiti letters. Door signs, name tags, coat hooks and place cards are among the uses it cites.

**What should the lettering be?**

| If you want | Ask for |
|---|---|
| A finished sign in color | A colored sign |
| A graffiti look | Graffiti style |
| Something for each person on a list to color | A page to color in for each name |
| Separate letters for a wall | Letters to cut out |

**What happens to the result next?**

| Next step | File type |
|---|---|
| Printing it | PDF |
| Using one sign as an image | A picture of a single sign |
| Sending it to a cutting machine | SVG |

One condition in the second table is worth remembering. The picture format is described as covering a single sign. The PDF is the format described for printing, and the SVG is the one intended for cutting machines.